Claude Mythos 5.1 (`claude-mythos-5-1`) is the previous Mythos and the same model as Claude Fable 5.1 in capabilities, limits, per-token pricing and API behavior. One exception applies: the API enforces its history-editing check, which concerns edits to earlier turns, by default on the Claude API, Vertex and Foundry. Only verified organizations can use it, and Claude Platform on AWS does not offer it. For new work, prefer `claude-mythos-5-2` where the organization has access and `claude-fable-5-2` otherwise.